**Q: Is there a way to tell who sent an organization invite in the Claude API? I expected a plain user ID.**

The `created_by` field of the `OrganizationInvite` object holds that information, but it is an object whose shape depends on its `type`:

- `user_actor` is a user and carries `user_id`.
- `service_account_actor` is a service account and carries `service_account_id`.
- `admin_api_key_actor` is an Admin API key and carries `admin_api_key_id`.
- `api_actor` is an API key and carries `api_key_id`.
- `anthropic_actor` is Anthropic staff, and its `email_address` is always null because staff aren't named.

```json
{
  "created_by": {
    "type": "user_actor",
    "user_id": "user_01WxYzAbCdEfGhJkMnPqRsTu"
  }
}
```

The whole `created_by` field is null if the sender isn't recorded, so check for null before reading `type`.